**Spot the difference: three `s3:PutObject` grants in the EFS S3 template**

Three write statements in the CloudFormation template for an Enterprise Frontier Safeguards (EFS) customer-held bucket look alike. One lives in `TranscriptsRolePolicy` and two in `ReviewRolePolicy`. Both are standalone `AWS::IAM::RolePolicy` resources, with policy names `anthropic-efs-transcripts-${BucketName}` and `anthropic-efs-review-${BucketName}`.

This statement covers summaries and notices:

```yaml
- Sid: ReviewCreatesSummariesAndNotices
  Effect: Allow
  Action: s3:PutObject
  Resource:
    - Fn::Sub: "${RetentionBucket.Arn}/review-summaries/*"
    - Fn::Sub: "${RetentionBucket.Arn}/review-notices/*"
  Condition:
    StringEquals:
      s3:x-amz-server-side-encryption: aws:kms
      s3:x-amz-server-side-encryption-aws-kms-key-id: {"Fn::GetAtt": [RetentionKey, Arn]}
    "Null":
      s3:if-none-match: "false"
    StringNotEquals:
      aws:SourceIdentity: anthropic-efs-review-removal
```

The table sets it beside the other two.

| Statement | Objects | Source identity rule | `If-None-Match` |
|---|---|---|---|
| `TranscriptsWritesNamingTheKey` | `transcripts/*` | Must equal `anthropic-efs-transcripts` | Required |
| `ReviewWritesCasesNamingTheKey` | `review-cases/*` | Must not be `anthropic-efs-review-removal` | Not a condition |
| `ReviewCreatesSummariesAndNotices` | `review-summaries/*`, `review-notices/*` | Must not be `anthropic-efs-review-removal` | Required |

All three demand `aws:kms` encryption and the full ARN of the stack's key, `RetentionKey`. For transcripts, this puts every object under that key, and `If-None-Match` makes S3 refuse a write onto a name already in use.

The differences are two. The transcript statement names the one identity it admits, while the review statements name the one identity they exclude. Review cases are also the only objects of the three groups whose writes need no `If-None-Match`.

Both policies grant the key on the same terms. Each allows `kms:GenerateDataKey` and `kms:Decrypt` only when `kms:ViaService` equals `s3.${AWS::Region}.${AWS::URLSuffix}`, which means through S3 in the stack's region. The verify role has that same restricted grant and adds `kms:DescribeKey`, which neither the transcripts role nor the review role holds.